**Top-level metadata on Claude responses via the OpenAI client: populated or not?**

*I log which model answered, when, and the response identifier. Do those survive if I point the OpenAI SDK at Anthropic?*

They do. The OpenAI SDK compatibility layer on the Claude API, which accepts requests from an official OpenAI SDK once the base URL is `https://api.anthropic.com/v1/`, fully supports four top-level response fields: `id`, `object`, `created` and `model`. A log line built from those four has real values to record. Be more careful with the other top-level fields, since `service_tier` and `system_fingerprint` always come back empty through this layer.